A trust and verification layer for AI in financial services was the subject of an article that Anthropic released on April 30, 2026 in its "How startups build with Claude" series. The layer is deterministic infrastructure, and the company behind it builds on AWS, Rust and Python, with containers handling orchestration. That company is Kepler, which dates from 2025 and has two founders: John McRaven, who serves as CTO, and Vinoo Ganesh, who serves as CEO.